**`sharepoint_create_sharing_link` (local Microsoft 365 connector, Claude Desktop)**

`sharepoint_create_sharing_link` is the write tool that Claude uses to make a sharing link through the local Microsoft 365 connector. It arrived in Claude Desktop 19.9903.0 under the Microsoft Graph scope `Files.ReadWrite.All`. A link made with it opens only for people in your organization, and they must sign in first. The link is view-only unless the user asks Claude for an edit link. Microsoft 365 refuses any link that the sharing settings of the tenant or the site don't allow.